A patent-drawing captioning service runs long agent jobs, and its developer has written a watchdog script that adds up tokens and kills the job when the estimated bill looks too high. The script sometimes crashes, and the spending continues.

A Managed Agents session budget (beta, header `managed-agents-2026-04-01`) moves enforcement onto Claude Platform. It is a hard cap on one session, set at creation in US dollars and written in cents: `"budget": {"type": "limit", "max_list_cost": {"amount": "500", "currency": "USD"}}` caps the session at $5. The platform prices usage at public list rates and stops issuing new model requests at the cap, although the request in flight still completes.

The Messages API has no session budgets. It offers task budgets, which are advisory token amounts that the model uses to self-regulate within one agentic loop, so they cannot replace the watchdog's hard stop.